Sofia's history seminar paper is due Friday, and she used an AI assistant while working through her sources. Her professor sometimes asks students to talk through their papers, and one paragraph contains an argument that Sofia is not sure she could defend.

The principle that covers her case is Diligence, one of the 4Ds (Delegation, Description, Discernment, Diligence) in the Claude Academy course AI Fluency for Students. In a learning context, Diligence means following academic policies while staying able to explain, apply and stand behind everything submitted, even if AI helped. Both halves apply. Sofia checks that her use of AI follows the academic policies of her course. Then she works on the shaky paragraph until she can explain the argument herself, because the course holds that AI's help does not remove that requirement from any submitted work.